A procurement officer's company pays 15% less than list price across the board, so staff mentally knock a bit off the cost figure in Claude Desktop on 3P (third-party). He would like the Usage page to show the reduced estimate without anyone entering rates model by model.

The managed-configuration key `inferenceModelPricingMultiplier` ("Price multiplier") does that with one value. It is a number between 0 and 1, available since version 1.37937.0, and it scales every estimated cost: 0.85 means 85% of the price.

```json
{
  "inferenceModelPricingEnabled": true,
  "inferenceModelPricingMultiplier": 0.85
}
```

The first line matters, because the multiplier is ignored while `inferenceModelPricingEnabled`, the key that shows the estimate, is off. The range ends at 1, so the multiplier cannot express a markup above the price. A `modelPricing` in Claude Code's managed settings takes priority over both keys.